Every night, a ticketing site's job fails a few times because Claude's event summaries don't match the JSON shape the database expects. A second bug comes from malformed arguments sent to the seat-hold tool. The developer has wrapped both in retry loops.

Structured outputs address both failures by guaranteeing schema conformance. The feature launched in beta on November 14, 2025, for Claude Sonnet 4.5 and Claude Opus 4.1, enabled with the beta header `structured-outputs-2025-11-13`. It came in two forms: JSON outputs for structured data responses, which suit the summaries, and strict tool use for validated tool inputs, which suits the seat-hold tool.

On January 29, 2026, structured outputs left beta on the Claude API for Claude Sonnet 4.5, Claude Opus 4.5, and Claude Haiku 4.5, with no beta header required. They remained in beta on Amazon Bedrock and Microsoft Foundry at that date.